**If I map a directory group to a Claude for Government seat tier that has a seat limit, can anything happen to the people already on that tier?**

It can move some of them off. A seat tier is the named access level that sets a user's Claude models and usage limits, and a reconciliation is the pass that applies directory changes and mappings to your user list. At a reconciliation, provisioned users who are on the seat-limited tier but belong to no mapped group can be moved to another tier. The exception is the tier marked **New members start here**: those users stay on it. Adding a mapping on the Group mappings page starts a full reconciliation, so check who is on the tier before you click **Add**.